Kofi writes Python for a nonprofit, and his grant-research agent has reached the token limit he set for its conversation. He wants the exact call that gets Claude to condense the history.

Server-side compaction, a beta feature of the Claude API, produces a summary that replaces the older messages. The request looks like this:

```python
summary = client.beta.messages.create(
    model="claude-opus-5-5",
    max_tokens=16000,
    betas=["compact-2026-09-04"],
    system=system,  # the same system prompt
    tools=tools,  # the same tools
    messages=history,  # the whole conversation
    compaction={"type": "summarize"},
)
```

Here `system` and `tools` match the agent's other requests, so Claude knows what the agent is working on, and `history` is the entire conversation. The `betas` value turns the feature on. The API returns one compaction block instead of a normal reply. Because a summary doesn't always come back, Kofi checks `stop_reason` and uses the block when it is `"compaction"`.